**A percentage built on a shaky numerator**

A farm supply cooperative wants one headline number: the share of Cowork sessions that reached into its inventory system. The developer plans to take the count of sessions that used the connector and divide it by all sessions. Much of the cooperative's Cowork work happens in cloud sessions, which run in Anthropic-managed environments instead of on the user's machine.

The matching field in Claude Enterprise Analytics API connector usage is `distinct_session_connector_used_count`, found in `cowork_metrics` and in `chat_cowork_unified_metrics.sessions` for Chat and Cowork unified, which brings Cowork's features into claude.ai chat. In both objects it can leave out many cloud sessions.

This limitation applies on any date, so choosing a later period does not remove it. If the cooperative publishes the figure, it should carry a note that cloud sessions may be missing and that the true share can be higher.